Before a customer meeting, a sales engineer spends hours gathering background and has little time left to plan the conversation. World Wide Technology (WWT) built market scan for this, a research tool that now handles the research behind each customer engagement and gives sales engineers more time for the conversation itself. Getting there took three attempts, according to Anthropic's case study. "We tried and failed twice to build that application," said Marc DeSantis, Senior Director responsible for WWT's AI Center of Excellence. Those two failures came under traditional delivery. The third attempt succeeded because business teams shaped the tool with Claude the way they needed it to look.